The founder of a six-person video studio on a Claude Team plan keeps hearing that editors are locked out before the day's scripts are finished. She wants them to continue past their seat limits without topping up by hand each time.

Usage credits with auto-reload fit. Signed in as an Owner or Primary Owner, she opens Organization settings > Usage and follows these steps:

1. Click "Enable" in Usage credits.
2. Pay for usage credits when prompted.
3. To turn on auto-reload, choose "Reload when balance reaches" and enter the amount to reload.
4. Set a monthly spend limit that covers the whole organization.
5. Enable usage credits for particular members or for everyone.

In the last step she can give credits only to the editors and leave the rest of the team on their included usage.